**Orla connector for Claude: read-only, or can it write?**

It can write, but only four things. The Orla connector for Claude records a transaction. It corrects the category, payee or note on a transaction that already exists. It sets the limit of a budget. And it records a shared expense. That is the complete list of writes in Orla's listing, which describes the connector as opening a user's books for reading and light bookkeeping. Corrections stop at those three fields, because a transaction's amount, date and account cannot be edited.